**A subfolder's own `.claude/settings.local.json` in Claude Code**

`.claude/settings.local.json` inside a subfolder lost two abilities in Claude Code 2.1.359 (January 5, 2027). While `blockReadsOutsideWorkingDirectories` or `blockWritesOutsideWorkingDirectories` is on, the file stopped granting outside folders, and `/add-dir` is the command to use instead. Separately, `autoMemoryDirectory` in that subfolder file became ignored. That setting has to go in the repository root's file.